Claude's JSON looks correct, but a Java ski-rental app can't turn it into a `Rental` object. The class sits inside `RentalService`, declared as plain `class Rental`.

The missing keyword is `static`. When using structured outputs, where Claude returns JSON matching a schema derived from a Java class, the Claude Java SDK hands deserialization to the Jackson Databind library (`com.fasterxml.jackson.databind`). Jackson is unable to instantiate a non-static inner class, so it has no way to build the object. Either of two declarations works. The class can stay nested and become static:

```java
class RentalService {
    static class Rental {
        public String item;
    }
}
```

Alternatively, `Rental` can be moved out of `RentalService` and declared as a top-level class. The rule covers schema classes in general, so any other nested class that describes part of the reply needs one of these two forms too.